Network engineer Aisha places a caching reverse proxy in front of several internal services to cut load. One of them is the endpoint that Claude Desktop calls for each employee's settings, and she asks whether caching it is harmless.

It is not. That endpoint is a bootstrap server, which authenticates each user and returns their Claude Desktop configuration as JSON, and the response can carry inference credentials. The server has to set `Cache-Control: no-store` on its response. Without that header, a reverse proxy or CDN between the app and the endpoint may cache one user's credentials and serve them to the next user. The reference Node.js handler sets the header first, before any token check:

```js
export async function handleBootstrap(req, res) {
  res.set("Cache-Control", "no-store");
  // token validation and profile selection follow
}
```